**Q: I have a wide monitor and the Claude Code chat in VS Code leaves lots of empty space. Can it fill the panel? Plans feel cramped too.**

One setting handles both, provided you use the new look. Claude Code 2.1.349 (December 16, 2026) added a `full` option to the VS Code setting `claudeCode.transcriptWidth`, which lets the chat fill the panel in the new look:

```json
{
  "claudeCode.transcriptWidth": "full"
}
```

The same release changed the plan tab to follow `claudeCode.transcriptWidth` in the new look, so plans could be wider than before. Both changes were described for the new look only.